**Q: I set up QuickDesign through npm a while back, so the skill is already in `~/.claude/skills/quickdesign/`. I believe I can add the Claude Code plugin on top without removing that first. Correct?**

Correct. The QuickDesign plugin places its skill (`SKILL.md` plus `references/`, `pipelines/` and `models/`) under `~/.claude/plugins/quickdesign/`, and it lives alongside the npm-installed copy without conflict.

With the plugin, new skill versions arrive whenever you run `/plugin marketplace update` in Claude Code, so there is no need for a manual `quickdesign init --skill-only --force`.

If you prefer a clean switch, delete the older copy after the plugin is installed:

```bash
rm -rf ~/.claude/skills/quickdesign
```

Keep the npm package @quickdesign/cli itself, since the plugin does not include the `quickdesign` binary.